Reading recordings across every sub-account takes the Zoom scope `recording:read:master`, while creating or updating meetings for all account users takes `meeting:write:admin`, and reading only one's own meetings takes `meeting:read`. Each string names a resource, then an action, and then, where one is present, a level. That pattern, `{resource}:{action}:{level}`, is the Classic scope format as the Zoom plugin's OAuth skill (in Anthropic's knowledge-work-plugins repository) documents it.